A bookmarked wiki page is the only setup reference for a print shop's order-proofing agent. Someone wrote it two releases ago, and the developer can't tell which steps still match the server build that she just downloaded.

A better reference is inside the download. Every release archive of self-hosted Claude Managed Agents, the option where you host the service and the sandboxes yourself, includes `operator-guide.md`. That file is the operator guide for that particular version.

This matters because you install each release yourself, so the version that you run is whichever archive you installed. She takes the guide from the archive of her build and works from it. When the shop installs a later release, that archive brings its own `operator-guide.md`. She can also have Claude read the file, so that Claude can help configure and run the server and write code that connects to it.